Teammates keep typing unexpected values after Lena's command, such as misspelled names, and she wants the command to notice before it does any work. She builds the plugin for a small data engineering team that uses Claude Code.

The input validation pattern from the plugin-dev plugin's command-development skill (anthropics/claude-plugins-official) handles this. It tests the command argument against a regular expression using bash execution, the syntax of an exclamation mark plus a backticked shell command:

```markdown
Validate input: !`echo "$1" | grep -E "^pattern$" && echo "OK" || echo "ERROR"`
```

Here `$1` is the first argument. The value is piped to `grep -E`, and the line prints "OK" when it matches `^pattern$` and "ERROR" when it does not. Lena replaces `pattern` with the expression her allowed values must fit, then writes the rest of the command to act on the result.